The error tool result `"Tool execution was interrupted before completion. Please retry."` can appear on every pending tool call of a subagent's child thread in Claude Managed Agents (beta), followed by a fresh `session.thread_status_idle` event whose `stop_reason` is `end_turn`. No model sampling takes place between the two. In a multiagent session, that sequence results from a `user.interrupt` hitting a thread blocked on `requires_action`. It describes ordinary child threads; a dynamic workflow run's thread is handled differently.